AIS vessel tracking is one of the areas of Kpler's maritime and commodities intelligence that Claude can reach, on a read-only basis, through a plugin in the Claude marketplace. Two tools in that plugin, the Kpler MCP connector, carry AIS in their names: one is `kpler_get_ais_latest` and the other is `kpler_get_ais_historical`.